**Q: A colleague told me the Specter plugin for Claude can show whether anyone on our team already knows the people at a company. Is that accurate?**

That matches what Specter claims. Its Claude marketplace listing says you can "See your team's connections to the people behind a business and find warm introduction paths through network tracking." A warm introduction is one made through an existing contact instead of a cold approach, and network tracking is Specter's term for the capability behind this feature. It sits alongside the plugin's other research functions, such as exploring funding histories, talent moves and competitors for companies you are looking into from within Claude.